**Adding or adjusting a model on a self-hosted Managed Agents server**

A self-hosted Claude Managed Agents server ships with a built-in catalog of models, and operators can add to it or override parts of it. An override can be partial: changing `max_tokens` for a catalog model leaves that model's other fields at their built-in values. Additions and overrides are both written as entries under the model's ID in the YAML settings file, and there is no environment variable for them. The setting, which has no default value, is `models.settings`.